**What does the webhook function in the Vercel self-hosted sandbox quickstart actually do when a request comes in?**

In the Vercel self-hosted sandbox quickstart (`managed-agents/self-hosted-sandboxes/vercel` in the anthropics/claude-quickstarts repository), the webhook handler is a Vercel Function at `api/webhook.ts`. It exports only `POST`. An incoming request has its body capped at 1 MiB and its webhook signature checked. After that, the function works through the self-hosted environment's work queue, polling for a work item and acking it, and repeats until the queue is empty. It handles 25 items at most. The event it listens for is Anthropic's `session.status_run_started`, which serves as a wake-up signal: each delivery drains what is queued, so one delivery can recover others that were missed.